A port authority's berth-scheduling system has parts in Go, C# and Java, each listing Claude models with a beta. One engineer proposes a single find-and-replace of the params type name across all three. That would work for Go only.

For Claude API version `2026-10-21`, beta headers on Models calls go through the beta namespace. In Go, `ModelGetParams` and `ModelListParams` lose their `Betas` field, and listing uses a differently named type:

```go
page, err := client.Beta.Models.List(ctx, anthropic.BetaModelListParams{
	Betas: []anthropic.AnthropicBeta{beta},
})
```

C# and Java keep the names `ModelListParams` and `ModelRetrieveParams`; what changes is where they come from. C# takes them from `Anthropic.Models.Beta.Models`:

```csharp
using Anthropic.Models.Beta.Models;

var page = await client.Beta.Models.List(new ModelListParams { Betas = [beta] });
```

Java imports them from `com.anthropic.models.beta.models` and calls `client.beta().models()`.